Several consultants at an engineering firm complain that documents in a shared Claude project sometimes will not open. The help desk technician wants a list of those failures instead of scattered screenshots.

Claude's Compliance API logs them as `claude_project_document_access_failed`, a failed attempt to access a document in a Claude project:

```
GET /v1/compliance/activities?activity_types[]=claude_project_document_access_failed
```

Every such activity includes `claude_project_id`, the tagged ID of the project the request targeted, so grouping failures by project is straightforward. Grouping by document needs more care. The field `claude_project_document_id` is optional and nullable, and it is absent when the request did not carry a well-formed document identifier. The technician's report should set those entries aside under their project instead of treating them as broken records.